# Memo to a team running Claude Mythos 5: what the upgrade involves

**First question: access.** Claude Mythos 5.2 is the counterpart of Claude Fable 5.2, with the same capabilities, offered only to organizations verified through Anthropic's verification programs. The Cyber Verification Program is one of them. Before anyone edits a model ID, confirm that our organization can use Claude Mythos 5.2.

**Cost.** Per million tokens, input drops from $10 USD on Claude Mythos 5 to $8 USD, output from $50 USD to $40 USD, and prompt cache reads from $1 USD to $0.20 USD.

**Code changes.** Four breaking changes from the Claude Fable 5 to Claude Fable 5.2 migration hold for us without modification:

1. Forced tool choice (`tool_choice` of `any` or `tool`) gets a 400 error.
2. Editing earlier turns invalidates thinking blocks, the blocks that carry the model's reasoning.
3. The `computer_toolset_20260801` toolset takes over from `computer_20251124`, which returns a 400 error everywhere except Amazon Bedrock.
4. With the beta advisor tool, our executor model needs Claude Fable 5.2 or Claude Mythos 5.2 as its advisor.

**Conversations in flight.** Sessions that began on the old model can continue on the new one with their reasoning intact, because Claude Mythos 5.2 reads Claude Mythos 5's thinking blocks. In Python, the switch is one line:

```python
model = "claude-mythos-5"  # Before
model = "claude-mythos-5-2"  # After
```

**Rollback.** Compatibility runs one way. Should we send a conversation back to `claude-mythos-5`, the API removes the blocks Claude Mythos 5.2 produced, since the older model can't read them. The request succeeds, so no error will flag the loss.